Too many steps for simple questions, and walls that the system couldn't route around for hard ones: these were the two failures of a design built as a directed graph of predefined workflow nodes. The company's CTO, Kay Zhu, described the design as "too rigid" and said that edge cases often broke it. It was nevertheless the system that had carried the product to millions of users. This was the original architecture of Genspark, as recounted in Anthropic's customer story about the company.